For years, a museum audio-guide scripter has started Claude's reply for it by ending each request with the opening words of an assistant message. One job runs on Claude Sonnet 4 (`claude-sonnet-4-20250514`), another on Claude Sonnet 4.5, and an old one on Claude Sonnet 3.7. All use the Messages API and are heading to Claude Sonnet 5.6.

That trick is called prefill, and Claude Sonnet 5.6 returns an error for it, so `messages` must not end with a prefilled assistant turn. Coming from Claude Sonnet 4.5 or Claude Sonnet 4, thinking budgets, sampling parameters and forced tool use return errors too. Thinking is always on in Claude Sonnet 5.6, including in requests that never mention it. The price per token is lower, while identical text produces about 30 percent more tokens.

The Claude Sonnet 3.7 job follows the Claude Sonnet 4 steps, which cover earlier Sonnet models.